Questions about how a skill's directory is laid out, what its YAML frontmatter holds, how it may be named, or how a host stages its content into context (progressive disclosure) are answered by the Agent Skills specification, including when the skill arrives over the Model Context Protocol (MCP). Later revisions of that specification take effect for MCP-served skills automatically. The MCP side supplies the transport binding and leaves the format as it is, with nothing redefined, narrowed or added. That binding is the Skills Extension, SEP-2640 (created 2026-04-23, Final).